**Version and beta header values for Get Deployment Run**

Get Deployment Run is the beta Claude API endpoint that fetches one Managed Agents deployment run, the record of a single deployment execution. Its example requests all send the same pair of headers, whether they target the Claude API directly, Claude Platform on AWS, or Google Cloud (Anthropic managed):

```bash
-H 'anthropic-version: 2026-10-21' \
-H 'anthropic-beta: managed-agents-2026-04-01'
```